**I'm new to this. Once Claude Code's security review tells me what's wrong, am I on my own for the repairs?**

You don't have to write the fixes alone. After the `/security-review` command identifies issues in your codebase, you can ask Claude Code to implement a fix for each one. The fixing is a step that you request once the findings are in front of you. Anthropic says this keeps security reviews in your inner development loop, catching issues early when they are easiest to fix. The command runs from the terminal before code is committed, so the review and the repair can both happen at that stage.